**Our prompt checks are limited to certain roles and a partial rollout. If I add upload screening, does it hit everybody at once?**

It follows the same controls. File checks, in beta for Claude Enterprise organizations, send details of covered claude.ai uploads to your AI security server, and **Limit by role**, the rollout percentage and shadow mode apply to them just as they apply to prompt checks.

The plumbing is shared as well. File checks arrive at the endpoint that prompt checks use, with the same signing secret, and the one **Failure handling** setting governs both when your server doesn't answer. Expect your existing endpoint to start receiving file frames, the requests that describe uploaded files.